A Ruby developer adds automatic backup models to a product-description generator. A single warning appears in the logs, and each new request tries the primary model again even right after a backup answered. A teammate's Go service acts the same way but logs nothing.

Both services use the Claude SDKs' client-side refusal fallback middleware (beta) without a `BetaFallbackState`, the object that remembers which fallback entry took over. Lacking one, each request begins at the model named in the request. Python, TypeScript, C#, Java, PHP and Ruby log one warning about it, and Go is the only SDK that doesn't.

To have related requests start at the entry that took over, the Ruby code creates `Anthropic::BetaFallbackState.new` and passes `request_options: {fallback_state: state}`. The Go code creates `&betafallback.BetaFallbackState{}` and passes `betafallback.WithBetaFallbackState(state)`.